The type name in a Terraform `resource` block cannot simply be edited to move a workspace from `anthropic_workspace` to `anthropic_beta_workspace` in the Anthropic Terraform provider (public beta). Changing only the type leaves the existing workspace unmoved. While `deletion_protection`, the argument that stops Terraform from destroying or replacing the workspace, is on, the resulting plan fails. When that protection is off, the plan archives the workspace and creates another one in its place.